Keeping application state and downstream notifications current as Zoom events arrive is an asynchronous job in the partner-built Zoom plugin's reference architecture. Working backward from that final stage, state projection and notifications are fed by event processors, the processors read from a queue, and the queue is filled by a webhook ingress that verifies signatures and handles URL validation for traffic from Zoom. The REST + webhooks chaining guide labels this path the Zoom Event Pipeline.